**Web fetch tool and the prompt cache**

Web fetch, one of the server tools on the Claude API, invalidates two levels of the prompt cache when its state changes. Those levels are the system cache, which covers the `system` part of the prefix, and the messages cache, which covers the `messages` part. Both directions count: going from disabled to enabled, and going from enabled to disabled. In this respect web fetch behaves exactly like the web search tool, whose toggling invalidates those same two caches.